A Step 1 audit, in an eval-driven search for a cheaper configuration of a Claude-powered app, is a review of the prompt that identifies what is wrong with it. Its findings carry no price. Only measurement reveals how much a given flaw costs, so the audit's list of problems is no evidence that the prompt is where the money goes. Treat that location as an open question until eval runs have answered it.